New conversations, visitor messages, assignments, resolutions and human handoff requests are examples of events that arrive as callbacks after a subscription to Chatway MCP Events. Within WooCommerce Customer Support by Chatway, a plugin in the Claude marketplace on claude.com, one skill both makes that subscription and deals with the incoming callbacks. The skill responsible is `chatway-real-time-events`.